**The agent's turn on an ending notice**

The turn on the ending notice is what a Claude Managed Agents (beta) agent does after a dynamic workflow run reaches `workflow_run.status_ended`. The notice itself never shows up as an event, while the events of the turn do. During this turn the agent may start a further run, so a client checks for open runs again instead of assuming that the work is over. There is no such turn when the run ended because the session was archived or terminated.